Treat any diagnosis that reaches you in HTTP headers after a Claude thinking-block drop as a bonus. The same applies after a 400 in preserved thinking's `error` mode. Four limits make it unfit as a dependency: it accompanies only some of these responses, streaming can miss it, a partner cloud's proxy may not forward it, and Anthropic has not published it, so it may be altered or removed unannounced. Detection of history edits should come from diffing consecutive requests. The header in question is `anthropic-thinking-prefix-mismatch`.